**Q: Once the claude-code dedupe command has its matches, how do they get posted?**

They are posted through a script in the repository. The fifth and final step of the dedupe command, `.claude/commands/dedupe.md` in anthropics/claude-code, tells Claude to use the comment script to post the duplicates:

```
./scripts/comment-on-duplicates.sh --potential-duplicates <dup1> <dup2> <dup3>
```

The placeholders `<dup1>`, `<dup2>` and `<dup3>` stand for the duplicate issues, passed after the `--potential-duplicates` flag. Three slots match the command's goal of finding up to 3 likely duplicates for a given GitHub issue. Claude reaches this step only if some duplicates remain after an agent has filtered out false positives.